**Troubleshooting: locked out of a Claude account**

**Symptom.** You cannot log in to Claude, so the usual route to support through your account menu is unavailable.

**What still works.** Anthropic can help without a login in three areas: account deletion, data exports and subscription support.

**Fix.**
1. Go to the Claude Help Center and click the message icon in the lower right corner.
2. Start a conversation.
3. Select "I can't login."

**If you pay for a subscription.** For paid subscribers who have trouble getting into their account, the support team can help locate login information, process a subscription cancellation and check whether you are eligible for a refund. Expect a verification step: the team needs to validate details about your account and the payment method you used before it can do any of these things.

**Once you are back in.** The lower right corner of the Help Center remains useful. Anyone logged in to a Claude or Console account, whatever its type, can click the icon there on any Help Center page to open the support messenger and chat with Fin, Anthropic's AI support bot.

**If you use Claude for free.** When logged in to Claude.ai, free users reach the messenger by clicking their initials or name in the lower left corner, then selecting "Help" and "Get help." There they can search help resources and chat with Fin. Free accounts come with all help documentation, Fin, and support for deleting an account in cases where self-serve deletion is unavailable.